`adapt-prior-model.md` holds the Claude for Manufacturing sequence for adapting a prior part's model, and that sequence begins and ends with read-only checks. The user opens the prior model, since opening it from the hub by script is not verified. Its name, document reference, version number and unsaved changes are then read. After the run, the prior model's version is read a second time to confirm that it did not move, and a moved version stops the run.